**Q: Since the TRES Finance Asset Roll Forward lists inflows and outflows, I can see the date of each transaction there too, can't I?**

You can't. Asset Roll Forward is summary-level only and does not contain individual transaction dates, even though it has Inflows, Outflows and Fees columns. When a user needs transaction detail, the catalog in the `tres-report-advisor` skill of the TRES Finance plugin for Claude Code says to also export the Transaction Ledger. That report (API type `BASIC_RAW_TRANSACTIONS`) lists Timestamp and TX Hash among its key columns, so the two exports together cover both the summary and the individual transactions.